**When the action-creator skill applies**

The `action-creator` skill in Anthropic's Email Agent Demo lists four situations for its use. The user wants reusable actions for their specific workflows ("I often need to send payment reminders to ACME Corp"). The user wants one-click operations for their vendors or customers ("Forward bugs to engineering team"). The user wants to automate repetitive email tasks with their specific context ("Archive newsletters from TechCrunch/Morning Brew"). Or the user wants to build personalized email management tools for their business processes.